Typing `node` and then `bun` on her build server, the maintainer of a Claude wine-pairing assistant gets "command not found" twice. Her eval has finished, but the claude-api skill's report builders need one of those two runtimes, so `report.html` cannot be generated.

The skill's eval workflow (`/claude-api build-eval`) has a defined fallback for this case: a markdown table computed from `results.jsonl`, delivered together with the paths to the trace files. The table lists each case, its split, and for every variant the mean of the primary metric over the repetitions whose status was ok.

```markdown
| case | split | baseline | v1 |
|------|-------|----------|----|
```

These are the same numbers a builder would have written to `trajectory/scores.tsv`. The missing runtime does not make hand-rolled HTML acceptable; the table and the trace paths are the whole deliverable.